**Extra controls and further reading for 30-day retained data**

An organization whose prompts and outputs to covered models (Mythos-class models and similar future models that Anthropic designates) are retained for 30 days may want additional controls over that data. If it is eligible, it has two options to add: customer-managed encryption keys and access transparency audit logs. To understand what threats the retained data is modeled against and which privacy controls apply, the place to look is the technical white paper in the Anthropic Trust Center.